**Describing a lifecycle in an html-plan plan**

A scheduled message passes through states such as scheduled, sending and failed, and a plan may need to show those stages together with what the screen looks like in each. The html-plan plugin does this with `doc-machine`. After an opening line like `machine msg initial scheduled`, each state is declared with an id, an optional `final` and one short sentence after `#`. Transitions follow the pattern `from -event-> to : label`.

```
state failed      # Kept, with the error.
sending   -fail->   failed    : error
```

The label is printed on the arrow, with the event name as fallback, which is why two words, a code or a key is the advised length.